The MCP Inspector, built into the Python MCP SDK, removes the need to wire an MCP (Model Context Protocol) server into a full application just to test basic functionality. A developer runs the server's tools from a browser instead, which makes development much faster and more reliable. The inspector becomes essential as the servers being built grow more complex.